Code that logs a workspace ID for each Claude API response has to allow for a missing value. Admin API requests are one example, because the credential there doesn't resolve to a workspace. A failure that occurs before authentication finishes, a 401 error for instance, is another. In both cases the response arrives without the `anthropic-workspace-id` header.